Signing a PDF, filling one in, reading a bill or a bank statement, finding a deadline, checking whether a message is a scam, and tidying or locating files are all jobs that one Claude marketplace plugin says Claude can do with it. These abilities are claimed in the listing for Desktop Steward, a plugin that works through the free app of the same name on the user's computer.